`is_remote` is a true-or-false dimension in the Claude Code Analytics API, an Admin API: `true` marks usage from remote Claude Code sessions, and `false` marks local sessions. Its neighbor `terminal_type` names the terminal or environment involved, with example values including `vscode`, `iTerm.app` and `tmux`. A record for local work in `vscode` contains these two fields:

```json
"terminal_type": "vscode",
"is_remote": false
```